`disableAutoUpdates` determines whether Claude Desktop on third-party (3P) needs the auto-update hosts on the perimeter firewall, the corporate boundary that controls what a device can reach. While the setting is `false`, three hosts must be allowed. `claude.ai` serves the update feed, `api.anthropic.com` serves the update feed as well (including on Linux), and `downloads.claude.ai` delivers the update binaries. The separate `updateViaUpdatesHost` setting can move the feed from `api.anthropic.com` to `releases.claude.com`.